An owner at an accounting firm added the new branch office's address to the firm's trusted networks, yet five minutes later staff there still can't open Claude. The firm is a Claude Enterprise organization using IP allowlisting, the beta feature that limits access to listed IP ranges.

The delay is within the expected window. Changes to an organization's IP allowlist can take up to 15 minutes to apply, in Claude Platform and Claude Enterprise organizations alike. The owner should let that time pass before concluding that the entry is wrong.

Claude Enterprise adds a further caveat: changes can take longer to reach connections that are already open, the Office add-ins and Remote Tools. An accountant working in an Office add-in may therefore see the change later than the 15-minute mark.